**End-customer ZDR process in three stages**

Claude Platform's process for offering zero data retention (ZDR) to end customers, your own customers, on the certain models it covers has a set sequence:

1. Compare end customers with Anthropic's eligibility criteria. Matching them to Anthropic's eligibility list on your own systems is one way.
2. Keep eligible traffic apart from all other traffic.
3. With user profiles created, mark the end customers who are eligible.